The volunteer who maintains a local history society's archive site, Ingrid, already tells crawlers where they aren't welcome using an ordinary text file on her server. She wonders whether Anthropic needs some special mechanism or whether that familiar file is enough.

The familiar file is the right tool. Anthropic's bots respect "do not crawl" signals by honoring industry standard directives in robots.txt. This holds for all three of them: ClaudeBot, which collects content that could contribute to model training; Claude-User, which accesses sites when people ask Claude questions; and Claude-SearchBot, which analyzes content to improve search results. Ingrid names the bot and gives the directive:

```
User-agent: ClaudeBot
Disallow: /
```

The file belongs in the top-level directory of the site, and each subdomain she wants to opt out needs the rule too.